A pharmacy chain's scheduling app reaches Claude through Claude Platform on AWS. Its network limits outgoing traffic, so the developer allowed Anthropic's inbound IP addresses, which a network uses to reach the Claude API at Anthropic. The app's requests are still blocked.

Those addresses don't apply here. On Claude Platform on AWS, API requests go to the cloud provider's endpoint:

```text
aws-external-anthropic.{region}.api.aws
```

The `{region}` placeholder is replaced with your workspace's AWS region. This hostname resolves to AWS IP address ranges, so the existing rules for `160.79.104.0/23`, `153.61.224.0/22`, and `2607:6bc0::/48` don't match the app's API traffic. The developer needs outgoing rules that let the app reach that regional endpoint. AWS lists its IP address ranges at https://docs.aws.amazon.com/vpc/latest/userguide/aws-ip-ranges.html.